A developer building an internal dashboard needs a data model for what comes back after his tool attaches a Claude Tag Bundle in Slack. He was about to hard-code exactly two possible shapes. The beta Attach Bundle endpoint of the Claude API returns a Bundle Target, typed `BetaClaudeTagBundleTarget`, which stands for one Bundle attached to one Slack channel or one Slack workspace. It comes as either `BetaClaudeTagSlackChannelBundleTarget` or `BetaClaudeTagSlackWorkspaceBundleTarget`, and more types of target can be added. His parser should therefore branch on the `type` field and have a path for a value other than `"slack_channel"` or `"slack_workspace"`.